**Decision guide: should this cost be added back to EBITDA?**

EBITDA is earnings before interest, taxes, depreciation and amortization, and an add-back removes an expense from the calculation so that adjusted EBITDA rises. The datapack-builder skill in the investment-banking plugin of Anthropic's financial-services GitHub repository names six common EBITDA adjustments: restructuring charges, stock-based compensation, acquisition-related costs, legal settlements and litigation, asset sales or impairments, and related party adjustments. The questions below apply the skill's rules to the first four.

**Is it a restructuring charge?** Add it back only when it is truly non-recurring, as with a facility closure or one-time severance, and record its specific nature along with the reason it will not recur. If the company restructures every year, do not add it back. The skill's own example of a note reads: "2023 restructuring: $3.0M facility closure, documented in source materials, one-time event".

**Is it stock-based compensation?** The skill describes adding it back as the industry standard for private equity analysis and treats it as a non-cash operating expense. Handle it the same way in every period, and note when the amount is unusually high or contains one-time grants.

**Is it tied to an acquisition?** Transaction fees and integration costs are added back, with amounts documented by type and a citation for each adjustment. Ongoing integration investments are not added back.

**Is it a legal settlement?** Add it back only if the incident is truly isolated. Document what the settlement concerned, weigh recurrence risk by asking whether this is one settlement or a pattern of litigation, and consider whether it belongs to the normal course of business.